**Overriding several options in one chained call**

Two overrides, a timeout and a base URL, fit into one fluent statement in the Anthropic C# SDK. The statement starts from an `AnthropicClient`, passes a lambda that produces adjusted options, and continues into `Messages.Create` to send the `MessageCreateParams` request to the Claude API:

```csharp
await client.WithOptions(options => options with { BaseUrl = "https://example.com", Timeout = TimeSpan.FromSeconds(42) }).Messages.Create(parameters);
```

The timeout is given as a `TimeSpan` of 42 seconds. C#'s `with` expression builds the new options, and the SDK method receiving the lambda is `WithOptions`.